Suppose Claude needs to call `crm.example.com` with an access token that `login.example.com` issues in exchange for a signed JWT. With the Claude Tag API (beta, Claude Enterprise only), you store the RSA private key, token endpoint, issuer, and audience in an `oauth2_jwt_bearer` credential. The Python SDK method for this is `credentials.create` under `client.beta.organization.claude_tag.bundles`, which takes the Bundle's ID first.

```python
from pathlib import Path

import anthropic

client = anthropic.Anthropic()

auth = {
    "type": "oauth2_jwt_bearer",
    "private_key": Path("private-key.pem").read_text(),
    "token_endpoint": "https://login.example.com/oauth2/token",
    "issuer": "crm-client",
    "audience": "https://login.example.com",
}

credential = client.beta.organization.claude_tag.bundles.credentials.create(
    "capp_011CZkZjLP1cWxj5EtMmdgbq",
    display_name="Customer records",
    allowed_hosts=["crm.example.com"],
    auth=auth,
)

print(credential.id)
```

The last line prints the new credential's ID.